Key trends, spikes in mentions, changes in sentiment and the most important discussions over a 30-day period can be gathered into one concise overview in Claude. The prompt for it is "Summarize my project from the last 30 days." This description comes from the Claude marketplace listing for Brand24, the social listening app that lets Claude answer using a person's Brand24 data.